**Does a managed agent disappear when my process exits?** I've been treating the object returned by `client.Beta.Agents.Create` like an in-memory helper that my C# app rebuilds at every startup.

It stays. In Claude Managed Agents (beta), an agent is persistent: you create it once and refer to it by its ID from then on, for instance when starting sessions. Rebuilding it on each launch is unnecessary.

The recommended setup takes creation out of application code. Describe your agents and environments in files kept under version control, and sync them with the `ant apply` command of the Anthropic CLI. If you have to create them from C#, run that code as a setup step and store the resulting agent and environment IDs for the application to read.